While measuring cache efficiency for a legal-research chatbot built on the Claude API, a machine learning engineer searches each usage record for one flat number of tokens written to the cache. He finds an object where he expected an integer.

In the messages usage report of Anthropic's Admin API (`usage_report/messages`, called with an `sk-ant-admin...` key), cache creation tokens are nested. Each result has a `cache_creation` object with two fields, `ephemeral_1h_input_tokens` and `ephemeral_5m_input_tokens`, and the total is their sum. In Python, where `result` is one entry of a time bucket's `results` list:

```python
cache_creation = result.get("cache_creation", {})
cache_creation_tokens = (
    cache_creation.get("ephemeral_1h_input_tokens", 0)
    + cache_creation.get("ephemeral_5m_input_tokens", 0)
)
```

Reading only one field would miss whatever the other holds. The Claude Cookbook's guide uses the sum in its efficiency figure: cache reads divided by the total of uncached input, cache creation and cache reads, times 100.